Priya has taken over an internal integration from a colleague who left. The only record of the team's tunnels is a spreadsheet that nobody has updated in months, and she wants the current list from the system itself.

The Claude API's Tunnels API has an endpoint for this, called List Tunnels. She sends a `GET` request to `/v1/tunnels`, and the response contains a list of tunnels, so the spreadsheet is no longer her only reference.

```bash
curl https://api.anthropic.com/v1/tunnels \
    -H 'anthropic-version: 2026-10-21' \
    -H 'anthropic-beta: mcp-tunnels-2026-06-22' \
    -H "Authorization: Bearer $ANTHROPIC_API_KEY"
```

One caution applies before she builds a permanent report on it. List Tunnels, like the whole Tunnels API, is in research preview and may change without a deprecation period. Priya keeps the call in one small script so that she can adjust it quickly if the endpoint changes.